The `step_up_credential_revoked` activity of the Claude Compliance API records that a passkey for confirming sensitive actions was removed from a user's account. `GET /v1/compliance/activities` returns it as a `StepUpCredentialRevoked` object. The `credential_id` field, a string, identifies the credential that was removed, with values in the form `"sucr_..."`. The object also includes an `actor` and an optional `created_at`.